Saving the string that lets a paused Claude response continue calls for two checks: how long it stays usable and how much space it takes. A job queue that resumes turns later depends on the first, and a database column that holds the value depends on the second. That string is the `token` inside `stop_details.resumption`, present when the type is `available`. Its lifetime and size are among the limits of Resumable Messages, a beta feature of the Claude API that uses the header `resumption-2026-10-08`.